**Ctrl+C during a hung sandbox pod delete**

Ctrl+C is the way out when `kubectl delete pod` hangs after printing `deleted` for a self-hosted Claude Managed Agents sandbox on Kubernetes. It leaves the delete in effect. Continue with the procedure for a `Terminating` pod, starting at the step that ends the pod's processes. Use `${POD:-$SANDBOX}` as the pod's name, where `POD` and `SANDBOX` are the variables set earlier to the pod's and sandbox's names:

```bash
kubectl -n cma exec "${POD:-$SANDBOX}" -c worker -- \
  /bin/sh -c 'kill -KILL -1'
```